# Code review: a bash script that archives Claude API service accounts

The submitted script retires a service account through the Claude API's Archive Service Account endpoint.

```bash
# ANTHROPIC_API_KEY: Admin API key
# Never run twice for the same account
curl https://api.anthropic.com/v1/organizations/service_accounts/$SERVICE_ACCOUNT_ID/archive \
    -X POST \
    -H 'Content-Length: 0' \
    -H 'anthropic-version: 2026-10-21' \
    -H "Authorization: Bearer $ANTHROPIC_API_KEY"
```

**Blocking: the first comment names the wrong credential.** The bearer token for this call has to be an OAuth access token with the `org:admin` scope. An Admin API key is not accepted, so anyone who follows the comment cannot archive an account. Please correct it.

**Please remove: the second comment.** Running the script twice is safe because archival is idempotent. A second call for an archived service account returns that account with its original `archived_at` value.

**Approved: the request shape.** A POST with no body and `Content-Length: 0` is correct. The `anthropic-version` header is optional, and sending `2026-10-21` as its string value is fine.

**Requested: handle the response.** The script ignores what comes back. Success is HTTP 200 with a `ServiceAccount` object in the body. For failures, print `error.details.error_code` from the response body, because the endpoint can return `api_key_requester_unconfirmed` or `sandbox_egress_restricted` and both arrive as HTTP 403. The script should also expect HTTP 400 when a live (non-archived) federation rule still targets the account, along with the general HTTP errors that any method can return.

Suggested header for the revised script:

```bash
# ANTHROPIC_API_KEY: OAuth access token with the org:admin scope
# Safe to re-run: returns the original archived_at
```